A mobile team lead had review guidelines that his developers kept forgetting to call up. He wanted the guidance to come into play in Claude Code on its own when the work called for it, without anyone typing a command.

That need matches a model-invoked skill, which is activated by task context. The README of the example-plugin in Anthropic's claude-plugins-official repository gives a template for the YAML frontmatter at the top of such a skill's `SKILL.md`:

```yaml
---
name: skill-name
description: Trigger conditions for this skill
version: 1.0.0
---
```

The template has three fields. `name` identifies the skill, `version` carries a version such as `1.0.0`, and `description` states the trigger conditions for the skill. He therefore wrote his description to spell out the situations in which the review guidelines should apply, and saved the file in its own subdirectory under `skills/`.